`host` and `input_sha256` describe the target and arguments of tool requests aimed at a user's computer, on Control blocks in Anthropic's Compliance API remote session messages. `host`, set for `remote_tool_call` and `remote_tool_result`, is the name of the computer the call was for, as the session reported it. It reads `unknown` on a `remote_tool_result` whose request named no computer. `input_sha256`, set for `remote_tool_call`, is a hexadecimal SHA-256 hash of the arguments sent, so equal arguments hash equally. A request asking what became of a call may lack that call's arguments.